**Do RBAC group member results include email addresses?**

*Question:* When I list the members of an RBAC group through the Claude API, do I only get user IDs? I was expecting to need a second lookup for emails.

*Answer:* Anthropic's example 200 response for the beta List RBAC Group Members endpoint shows an email on the member object itself. That object carries five fields: `created_at`, `email`, `rbac_group_id`, `type` and `user_id`.

```json
{
  "created_at": "2024-10-30T23:58:27.427722Z",
  "email": "user@example.com",
  "rbac_group_id": "rbac_group_012rppKaSVsmTo6NqRDXQXNF",
  "type": "rbac_group_member",
  "user_id": "user_01WxYzAbCdEfGhJkMnPqRsTu"
}
```

The `created_at` value is a timestamp, and member objects arrive inside the response's `data` array. The RBAC Groups API is for Claude Enterprise organizations only.